**Customize menu: installing a Claude plugin**

Customize is the menu in Claude's left sidebar that gathers plugins, skills, and connectors in one place. On the web it is also at claude.ai/customize. To install a plugin:

1. Open Customize.
2. Open the Plugins tab.
3. Open the Discover tab.
4. Select the plugin and click "Add."

A custom plugin file that you built yourself can be uploaded as well. If the message box shows "Chat" and "Cowork" options and you want Cowork, open the "Cowork" tab first and then Customize. In the new Claude experience, open Customize directly.